Recipe text scraped from food blogs goes into a meal-planning agent, which forwards it to a nutrition-analysis API. The developer, building on Claude Managed Agents, notices that the payloads are full of material written by strangers and wonders whether the API key could end up mixed into them.

The setting to use is `injection_location` on the `environment_variable` vault credential. It chooses where in an outbound request the sandbox's placeholder is replaced by the real key. Created like this inside `auth`, the credential is header-only:

```json
{ "injection_location": { "header": true } }
```

Headers are where most services read an API key, so this narrower configuration usually suffices. The body is the broader exposure surface, because bodies are often assembled from content the agent is working with. If the nutrition API reads its key from a body field, header-only won't authenticate, and body injection is needed.